After an annual staff questionnaire, an HR coordinator named Femi is left with a large pile of free-text answers to sort and condense. He also has a folder of vendor emails and documents from which he needs only a few details.

Both chores fall under the productivity use case on Anthropic's Claude in Microsoft Foundry page. Anthropic says Claude can extract relevant information from business emails and documents, which fits the vendor folder. It says Claude can categorize and summarize survey responses, which fits the questionnaire. More broadly, Anthropic says Claude can "wrangle reams of text with high speed and accuracy," meaning that it can handle large amounts of text. If Femi's employer uses Azure, Claude is generally available to it in Microsoft Foundry.